Support at https://support.claude.com/ is the contact for help with production issues on Claude Platform, while the Claude Platform release notes carry updates to Claude API beta features. Betas are the experimental features enabled with the `anthropic-beta` header or the SDK's `betas` parameter. They may have breaking changes with notice, be deprecated or removed, have different rate limits or pricing, or be unavailable in some regions, which gives anyone who depends on one a reason to follow those updates.